# How to prepare Claude for Excel and PowerPoint for a finance team

These steps draw on features that Anthropic announced for the Claude for Excel and Claude for PowerPoint add-ins.

**1. Choose an access route.** An organization can use both add-ins with a Claude account. Alternatively, it can send traffic through its existing LLM (large language model) gateway to Claude models on Amazon Bedrock, Google Cloud's Vertex AI, or Microsoft Foundry. Anthropic describes this flexibility as meeting customers where their compliance posture already lives.

**2. Take stock of existing skills.** A skill is a workflow saved as a one-click action. Skills previously configured in Claude's desktop or web app work in the add-ins out of the box, just as MCP (Model Context Protocol) connectors do. This holds for personal skills and for organization-wide ones.

**3. Check what comes preloaded.** Before creating a spreadsheet skill, see whether an Excel starter skill covers the job:

- Cleaning messy data in a range, the active sheet, or a whole file
- Running comparable company analyses
- Building and populating LBO, DCF, and 3-statement model templates
- Auditing a model for formula errors and balance-sheet integrity

**4. Record standing preferences as instructions.** Instructions are persistent, app-level preferences that should always apply. Anthropic's examples are flagging cells that reference hardcoded assumptions, holding PowerPoint bullets to a single line, and always using the firm's number formatting in Excel. Each needs setting only once and then applies automatically without additional prompting. Claude can help with writing and editing them.